Two responses from `GET /v1/compliance/organizations/{organization_id}/security_posture`, the Compliance API's Security posture endpoint, can disagree while every setting stays the same. The endpoint evaluates each security control again on every call, and settings are not the only thing that affects the outcome. An end date can come between the two calls, or Anthropic can change a recommended value. A changed `status` or `rating` is therefore not evidence that a person edited the organization's configuration.